A business whose revenue fell by more than 5% from one month to the next gets a red mark, and a smaller decline, between -5% and 0%, gets yellow. Flat or growing revenue, at 0% or higher, counts as green. Those are the editable defaults for the month-over-month revenue trend in `thresholds.md`, a file of the business-pulse skill in Anthropic's Small Business plugin.